**ai-tool-handoff (Corporate Legal plugin)**

ai-tool-handoff is a component of Corporate Legal, a plugin in the Claude marketplace. According to the plugin's listing, it detects when Luminance, Kira or a similar bulk-review tool is in use and hands the high-volume clause extraction off to that tool. It then runs QA (quality assurance) on what the tool produces, following a trust level set in a configuration under `~/.claude/plugins/config/`.